The type checker told Rafael that a safety check in his patch to the Anthropic SDK for Python was unnecessary. He sees two ways to keep it: loosen the declared type so the check looks needed, or silence the warning.

Both are named in the repository's own rules in `REVIEW.md` of anthropics/anthropic-sdk-python. Reviewers report as Important an `isinstance`, `None` or `callable` check for a case the value's type already rules out, where the diff widens the annotation or adds a `reportUnnecessaryIsInstance` or `reportUnnecessaryComparison` suppression to keep it.

One condition lifts the rule: the check is not reported if a wrong value would be a security problem. Rafael's value carries no such risk, so he removes the check, keeps the original annotation and adds no suppression.